`corpus_prepare`, `write runs/briefs`, `find` and `coverage`, in that order, form the core tool chain that the contracts `verify` skill in anthropics/healthcare says to drive after changes to the contracts engine. `corpus_prepare` runs on a temp directory containing a .txt file. The `find` step is tested two ways, using cites of this shape:

```
cites: [{doc_id, lines, has}]
```

Valid cites should give one citation per cite with `kind:"exact"`. A bogus `has` should cause that row to be rejected while the batch stays intact.